Claude 4.7 and every later Claude model leave extended thinking unsupported. Extended thinking is the deprecated Messages API mode in which a request sets `thinking.type: "enabled"` and a `budget_tokens` value, a fixed token budget for reasoning. When one of these models receives such a request, it rejects it with a 400 error. That response is expected behavior and signals an unsupported setting. The remedy is to change the request to adaptive thinking, which Anthropic recommends as the alternative to the legacy feature.